A contractor building a chess-lesson app in React worries about two timing problems: entering the call before the library is ready, and entering it again after the player is already connected.

The join effect in the Zoom plugin's React example for the Zoom Video SDK (anthropics/knowledge-work-plugins) begins with a guard for both cases, `if (!client || isJoined) return;`. When there is a client and the session has not been joined, the effect awaits `client.join`, stores the media stream in state and sets `isJoined` to true:

```typescript
useEffect(() => {
  if (!client || isJoined) return;

  const join = async () => {
    await client.join(topic, signature, userName);
    const mediaStream = client.getMediaStream();
    setStream(mediaStream);
    setIsJoined(true);
  };
  join();
}, [client, topic, signature, userName, isJoined]);
```

`getMediaStream()` comes after the awaited join, as the SDK lifecycle requires.